Couples using a wedding planning app keep asking for a budget they can open in Excel. The developer's workaround has Claude write comma-separated rows that a helper script converts into a workbook.

Anthropic's pre-built `xlsx` Agent Skill creates the Excel file itself. Agent Skills are folders of instructions, scripts and resources that extend Claude, and the Claude Messages API takes them in the `container` parameter. They require the code execution tool in `tools` and a model that supports that tool. In the Anthropic Python SDK with `claude-opus-5-6`:

```python
client = anthropic.Anthropic()

response = client.messages.create(
    model="claude-opus-5-6",
    max_tokens=4096,
    container={
        "skills": [{"type": "anthropic", "skill_id": "xlsx", "version": "latest"}]
    },
    messages=[
        {
            "role": "user",
            "content": "Create an Excel file with a wedding budget spreadsheet",
        }
    ],
    tools=[{"type": "code_execution_20250825", "name": "code_execution"}],
)
```

The type `anthropic` marks the Skill as one Anthropic maintains. The response carries a `file_id` for the workbook, which the app downloads with the Files API.